Request bodies and custom headers have something in common in a move to `anthropic` Python SDK 1.x: either may carry a value of type `bytes`, and both cases need review. On the body side, look at `get`, `post`, `put`, `patch` and `delete` calls on the client whose `body=` holds `b"..."`, the output of `.encode()` or a bytes variable. On the header side, inspect these, checking also for the same header in two casings:

```
default_headers
extra_headers
ANTHROPIC_CUSTOM_HEADERS
```